Rosa runs a bakery and wants to name her recipe-scaling skill after the assistant it runs on, with a few angle-bracketed tags in the summary for emphasis. Anthropic's "The Complete Guide to Building Skills for Claude" forbids both under its security restrictions for frontmatter, the YAML block at the top of a skill's SKILL.md file.

XML angle brackets (< >) are not allowed in frontmatter. Skill names containing "claude" or "anthropic" are also forbidden, since those words are reserved. The guide's stated reason is that frontmatter appears in Claude's system prompt, and malicious content could inject instructions. Rosa removes the brackets from her description and chooses a kebab-case name that describes recipe scaling without either reserved word.